**`between_tools` thinking on Sonnet 5.5**

`between_tools` is the lowest thinking setting that Sonnet 5.5 offers on the Claude API.

```
thinking: {"type": "between_tools"}
```

Thinking is the reasoning a model writes around its answers and tool calls. With this setting, Sonnet 5.5 does no up-front thinking before a reply's first output, but it keeps a lighter amount of thinking between tool calls. That makes it different from turning thinking off altogether. It works only when effort is `high` or below.